Two days remain before the month-end review, and a regional controller for a restaurant chain has nine lines flagged as too far from plan. She cannot dig into all of them at once and needs an order of work.

When multiple variances exceed their materiality thresholds (the cutoffs that decide what must be investigated), the variance-analysis skill in Anthropic's finance plugin (repository anthropics/knowledge-work-plugins) prioritizes them as follows:

1. **Largest absolute dollar variance**, because it has the biggest P&L (profit and loss) impact.
2. **Largest percentage variance**, which may indicate a process issue or error.
3. **Unexpected direction**, a variance opposite to the trend or expectation.
4. **New variance**, an item that was on track and is now off.
5. **Cumulative/trending variance**, one that grows each period.

She therefore starts with the biggest dollar miss, moves to the steepest percentage miss, and then works through reversals, newly off-track items and growing gaps.